**Q: To install Enterprise Search, I add the marketplace first and then install the plugin from it, correct?**

Correct. Anthropic's Enterprise Search plugin is installed with two commands, run in this order:

```bash
claude plugin marketplace add anthropics/knowledge-work-plugins
claude plugin install enterprise-search@knowledge-work-plugins
```

The first command adds Anthropic's `anthropics/knowledge-work-plugins` repository as a plugin marketplace. The second installs the plugin named `enterprise-search` from that marketplace. After installing, you can search across your connected tools with `/enterprise-search:search` followed by your question, or get a summary of today's activity with `/enterprise-search:digest --daily`.